Dependencies are the highest-risk items on any roadmap, and for that reason they need buffer built around them. Those that cross team boundaries require coordination and so should be flagged early. Both points are advice from the roadmap-update skill of the Product Management plugin (anthropics/knowledge-work-plugins), which adds four further steps: write all dependencies into the roadmap explicitly, name an owner responsible for resolving each one, set a "need by" date for when the depending item requires resolution, and decide on a contingency plan in case of a slip.